**Q: League's Claude adoption numbers?**

Anthropic's case study on League, a North American company that builds consumer health experiences for health plans and providers, puts Claude adoption at 98%. The starting point was already high: about 80% when League's company-wide rollout began in March 2026. A second 98% figure in the same case study measures something else. That one is the share of League's code that is AI-authored, which climbed from roughly 70% to 98% in the four months after League's March Accelatron event.